To get personalized product recommendations, a Latin American shopper can ask a question in ordinary language inside a messaging app. Claude then analyzes what was asked and draws on product databases to produce its suggestions. The same chat can carry the shopper through buying, with questions answered and transactions facilitated within the app. As described in Anthropic's case study, these are the product discovery and purchase assistance features of BrainLogic's assistant, Zapia.